`api_keys` is an array in the Compliance API's effective organization settings response that lists every Compliance Access Key configured for your parent organization. Since the list belongs to the parent, it comes back the same no matter which linked organization you query. There is one exception: a key for one organization lists only that organization's keys.